On a long train ride, Kenji strikes up a conversation with the passenger beside him, who speaks another language. His wireless earbuds are still paired, so he is surprised when Claude's translated speech plays out loud from the phone. He disconnects and reconnects the earbuds, and nothing changes.

His phone is behaving as intended. Live translation in the Claude mobile app uses the phone's own speaker and microphone, even when headphones are connected. The feature is built around two people sharing one phone, so Kenji should place it between himself and the other passenger and speak toward the phone instead of his earbuds. Each translation also appears on the screen.

Live translation is in beta on Pro, Max, and Ultra plans, in Claude for iOS (iPhone only) and Claude for Android.